Direct communication between people is where the Model Context Protocol (MCP) project does not want AI used, because participants gain from engaging with and learning from other humans. That goal explains why an agent may help write code, with disclosure, while AI-generated Discord messages, comments, replies, multimedia and overly verbose unedited issues are forbidden even when declared. Participation in conversations is the stated target of the prohibitions in the MCP AI Contribution Policy.